`subbly-store-insights` answers business questions about a Subbly store from live data, and it does so without changing anything. It is one of the components of Subbly Ecommerce Toolkit, the Claude marketplace plugin that connects an AI assistant to the Subbly ecommerce platform. Topics named in its description include how many active subscribers the store has, new signups, cancellations and why customers cancel, revenue and paid invoices.